**Q: Can my tooling count on `slack_channel_enabled` as a guard, so a channel with Claude active never gets removed from Claude Tag by accident?**

Not for every organization. Removal through the Claude Tag API (beta, Claude Enterprise only) usually needs Claude off, but there's an exception. An organization with a restricted compliance configuration, such as zero data retention, can't turn Claude off through the API, so its request removes the channel even while Claude is on. Two blocks do hold everywhere, with Claude on or off, and both return `400` with no `error_code`: the channel is a group direct message, or it has certain settings that an organization owner manages in claude.ai, such as a restricted runner pool.